Wen, a developer at a bike-sharing company, needs the requests for one Claude-enabled Slack channel to carry an extra beta header value. She asks whether adding it will rebuild the channel and whether she has to repeat the values already being sent.

The answer to both is no. The `anthropic_beta_claude_tag_slack_channel` resource in the Anthropic Terraform provider (public beta) has an optional `betas` argument, a list of strings sent in the `anthropic-beta` header. Its values are added to `experimental-claude-tag-2026-10-21`, which is always sent, and to the provider's own `betas`. Changing only this list updates the Claude Tag channel resource in place.

There is a specific recovery step if the API later stops accepting one of Wen's values. She corrects the list and then runs:

```
terraform apply -refresh=false
```